Volumes left by archived sessions, and by sessions past the idle limit, can be cleared in one command on a Docker Compose install of self-hosted Claude Managed Agents. The deletion can't be undone, so first copy out files you need from sessions that are finished or have passed the idle limit. Use your API client to archive the ones you're done with. If the stack has a custom project name, export it as `COMPOSE_PROJECT_NAME`. From the directory holding `docker-compose.yml`, run `docker compose exec sandbox cma-clean-workspaces now`.